**How to Start a Bar Practice Session with the Law Student Plugin**

These steps cover `bar-prep-questions`, a skill in the law-student plugin of Anthropic's claude-for-legal repository.

1. **Find out which exam you are taking.** The skill describes a bar exam in transition: as of the July 2026 administration, the NCBE's NextGen Bar Exam had launched in some jurisdictions, and others were still giving the traditional Uniform Bar Exam (UBE), which consists of the MBE, MEE and MPT. State-specific exams such as those of California, Louisiana and Puerto Rico form their own category. Look up your jurisdiction at https://www.ncbex.org/ under "Exams".

2. **Open the matching subject list.** For NextGen, the outline is at https://www.ncbex.org/exams/nextgen. For the traditional UBE, use https://www.ncbex.org/exams/mbe and https://www.ncbex.org/exams/mee. The skill sends students to the NCBE as the authoritative source on these points.

3. **Invoke the skill.** Give it a subject or one of its options:

```
/law-student:bar-prep-questions --mbe
/law-student:bar-prep-questions --essay
/law-student:bar-prep-questions --session <n>
```

4. **Answer the exam-type question if it comes.** When your practice profile, the file that holds details such as your bar jurisdiction and weak subjects, does not record your exam format or jurisdiction, the skill requires Claude to ask before writing a single question. You choose among NextGen, the traditional UBE and a state-specific exam, and you name the jurisdiction, because the tested scope turns on both.

5. **Find your results.** With `--session <n>`, you get a focused set of N questions, and the outcome is written to `study-plan.yaml` under `session_history`.